A routing workflow, which uses a Claude API call to categorize each request before sending it to a specialized pipeline, works well under these conditions:

- The application handles diverse types of requests that need different approaches.
- Categories that cover the use cases can be clearly defined.
- Claude can handle the categorization step reliably.
- The performance benefit of specialized processing outweighs the overhead of the routing step.